**Does tool result clearing keep a computer use loop under the image limit?**

*We enabled tool result clearing and I assumed that cleared screenshots no longer count. Is history management solved?*

Only the token side of it. Tool result clearing cuts token usage in a computer use agent loop, and it does so without invalidating thinking. The screenshots it clears, however, are still counted toward the Claude API's limits on image count and request size, so a long loop can hit those limits with clearing switched on.

Staying under them takes a method that shortens the history. On models with preserved thinking, that is on-demand compaction, which is in beta. On other models, it is pruning, which means removing older screenshots from the conversation.